Trust, well-defined roles, a goal written down as a north star, and the right access to information are what the strongest groups of people and AI agents have in common. Such groups are highly deliberate about their norms and ways of working. Claude Academy's course "Building Effective Human-Agent Teams" uses these traits to characterize the best human-agent teams.